**Briefing for agency teams: the Abency plugin for Claude**

**Who it is for.** Abency is a plugin in the Claude marketplace built with two audiences in mind, agencies and community managers. Its listing describes these users as people who want to operate faster from Claude ("quieren operar más rápido desde Claude").

**How access is scoped.** According to Abency's marketplace listing, every Abency token is restricted to the user's own organization. The listing adds that brands are strictly isolated from each other. These are the listing's claims about the product, and they bear on any team that handles more than one brand through Abency.

**Search Console access.** Users can query Google Search Console from Claude through the plugin. The four listed tools for this share the prefix `gsc_`:

- `gsc_list_sites`
- `gsc_top_queries`
- `gsc_search_analytics`
- `gsc_keyword_positions`

**Canva and other listed tools.** Abency's tool list includes a pair of Canva tools, named `canva_export_design` and `canva_list_designs`. Four further entries are `get_brand`, `get_connections`, `get_work_order` and `hours_summary`. The marketplace page gives these tools by name only and does not describe their inputs or outputs.

**Where to find it.** The listing is at claude.com/marketplace/plugins/abency, where its description is in Spanish and an "Add to Claude" link is shown.